In the Claude Messages API, the field named `stop_reason` explains why Claude ended its generation, and no successful response lacks it. It differs from an error, which signals that the request failed during processing. Application code reads the value and picks one of four paths: accept the output unchanged, keep the conversation going, try the request again, or switch to a fallback model. For instance, `end_turn` usually leads to accepting the output (with async tools, a tool call can still be running), while `refusal` normally leads to a fallback model.